Prompt caching on Claude Opus 5.6 (`claude-opus-5-6`) is billed at three rates, each per million tokens (MTok). A 5-minute cache write costs $5 / MTok, a 1-hour cache write costs $8 / MTok, and a cache read costs $0.20 / MTok. For comparison, the base input price of this model is $4 / MTok.